**New to Claude Free here. Do I have to switch something on to get my data encrypted, or is that only for paying users?**

You don't need to switch anything on, and encryption is not limited to paid plans. For Anthropic's consumer products, such as Claude Free, Pro and Max, including Claude Code when it is used from accounts on those plans, data is encrypted automatically. The encryption covers two states: in transit, meaning while the data is being transmitted, and at rest, meaning while it is stored. This statement is about the consumer products. Anthropic describes the protections for its commercial products, such as Claude for Work and the Anthropic API, separately.